Kofi, a freelance web developer, finds a handy-looking skill linked in a forum thread and tries to use it in Claude Code. Claude Code stops him with a message that includes the words `because it's from a known malware source`. His first instinct is to search the web for a general workaround.

He does not need to look elsewhere. When Claude Code reports that something is from a known malware source, the message itself contains the fix, and that fix is the one to follow. Kofi scrolls back, reads the whole message instead of only the alarming phrase, and does what it says.

This wording is not limited to skills. Claude Code can show `because it's from a known malware source` for a skill, for a plugin, or for a folder, and in all three cases the step to take is the one given in the message.